**How one customer's safety data ends up in another's bucket**

Suppose customer A leaves a platform, and the platform hands A's workspace and user profile to customer B. Under Enterprise Frontier Safeguards (EFS) on Claude Platform, B's safety data would then go to A's bucket and A's key. Editing the workspace can't fix this, since its customer can't be swapped or cleared. Keep each workspace and profile for the original customer only. In the Admin API, the field that makes this permanent link at workspace creation is `user_profile_id`.